**Q: When I get paged, does the Rootly plugin for Claude just tell me to open an incident or ignore the alert? I assumed it was a yes-or-no call.**

It has four possible recommendations, not two. The plugin's `alert-triage` skill assesses a Rootly alert or a group of alerts and recommends one of these: open an incident, attach the alert to an incident that already exists, wait with a clear condition for rechecking, or dismiss it as verified noise. The last two carry conditions. A recommendation to wait comes with a stated recheck condition, and dismissal applies to noise that has been verified. The skill is meant for pages and alerts, and the `/alert` slash command is an alias for it.